**How do I test whether my SSH config file is what breaks Claude Desktop connections on Windows?**

Ask `ssh` to evaluate it. Claude Desktop's SSH remote session connections from Windows fail if `ssh` rejects the user's `~/.ssh/config`. Signed in as the affected user, open a Command Prompt window and run this, substituting your own host:

```
ssh -G build01.corp.example.com
```

If `ssh` accepts the file, it prints the host's settings. Make sure that you test the client that Claude Desktop uses: if it isn't the first `ssh` on the `PATH`, type that client's full path in place of `ssh`.